When a Claude Managed Agents session hits a transient error and retries on its own, the webhook sent is `session.status_rescheduled`. An unrecoverable error, or archiving the session, produces `session.status_terminated` instead. An agent waiting on a new user message or a tool permission approval is reported as `session.status_idled`. Each time the status changes to `running`, not only the first time, subscribers to this beta feature receive `session.status_run_started`.